A finance manager knows what the company's tokens cost on the books at the start of the month and at the end, but has to show how one number became the other.

TRES Finance's Cost Basis Roll Forward report bridges opening to closing cost basis. In the tres-report-advisor catalog of the TRES Finance plugin for Claude Code it sits under Cost Basis Reports with API type `COST_BASIS_ROLL_FORWARD`. The workbook has three tabs: Summary, Inventory Reconciliation and raw_data, which holds 29 columns.

The bridge is visible in the columns: Open/Close Cost Basis ($) and Open/Close Inventory (T) mark the two ends, while Acquisitions (T/$), Disposals (T/$) and Fees (T/$) record the movement in token units and dollars. Realized Gains ($), Unrealized Gains ($) and Check columns are included as well.